The request builder in a ferry operator's crew-scheduling app adds a `tools` list only when the app has functions of its own to offer Claude. A new button should produce a shift spreadsheet, and that path currently sends no tools at all.

The button can use the Excel Agent Skill (`xlsx`), a pre-built Skill that creates and analyzes spreadsheets. Agent Skills require code execution, so any Messages API request that lists Skills in `container` also has to enable the code execution tool in `tools`. Its entry has a versioned `type` and the name `code_execution`. With `client` as the Python SDK client:

```python
response = client.messages.create(
    model="claude-opus-5-6",
    max_tokens=16000,
    container={
        "skills": [{"type": "anthropic", "skill_id": "xlsx", "version": "latest"}]
    },
    messages=[{"role": "user", "content": "Create a weekly crew shift spreadsheet with sample data"}],
    tools=[{"type": "code_execution_20260521", "name": "code_execution"}],
)
```

The builder should add that entry whenever it adds a Skill.